**How to Weigh Account Signals with the Common Room Interpretation Principles**

The account-research skill of the Common Room plugin includes `signals-guide.md`, the "Common Room Signal Types — Interpretation Guide". It groups signals, the observed activities of an account, as product (1st-party), community (2nd-party), intent (3rd-party) and relationship signals. After listing them, it gives four principles for interpreting them, which can be applied as steps.

1. **Note the timestamp on every signal.** The guide's first principle is "Recency matters most." Something that happened yesterday far outweighs something from 6 months ago, so the date should always be recorded alongside the signal.

2. **Look for signals that agree.** The second principle is written as "Signal clusters > single signals." A cluster is a set of signals pointing in the same direction, and the guide considers it much stronger than any individual signal.

3. **Check what is missing.** The guide states that "Absence of signals is a signal." Its example is a paid account with minimal usage and no community engagement, a combination that it treats as a risk indicator.

4. **Place the account in its stage.** The fourth principle is to contextualize signals against account stage. Conversion signals dominate for an account in trial. For a mature customer, the signals to attend to concern expansion and churn risk, where churn means losing the customer. For a prospect, intent signals are paramount.